A `REVIEW.md` with 65 Markdown links is skipped by Claude Code's Code Review, so its review instructions aren't applied, while 64 links is within the allowed count. When a **Claude Code Review** check run says files "carry more links than the review checks", count the Markdown links in the skipped root or subdirectory file, and in the files a root `REVIEW.md` includes. Trim any excess. This cause is known as too many links, and the threshold is more than 64.